An IT manager at a publishing house hears that the developers want an AI assistant in Slack. Her first question is practical: on the day it appears, what systems can it see, and whose login does it use?

For Claude Tag, which is @Claude in a team's Slack channels, the answer on day one is nothing. Claude Tag starts with no access to anything. It gains reach only when an Owner of the Claude organization provisions an identity for it. That identity has its own service-account credentials, and Anthropic's On-Call Kit calls this an "access bundle" in its TAG-SETUP.md guide.

The Owner also decides how far the bundle extends. It can be scoped to the whole Slack workspace or to specific channels, so the manager can ask for a bundle limited to the developers' on-call channel.